The NIH/FDA clinical trial protocol template bundled with the clinical-trial-protocol skill in Anthropic's anthropics/healthcare GitHub repository defines trial completion in Section 4.4, End of Study Definition. Its instruction text reads: "A clinical trial is considered completed when participants are no longer being examined or the last participant's last study visit has occurred." The template is a suggested format for Phase 2 and 3 trials funded by the National Institutes of Health and conducted under an FDA Investigational New Drug (IND) or Investigational Device Exemption (IDE) application.